**Which strings reveal tracing that could go blind on `anthropic` 1.x?**

*We run OpenTelemetry in one service and Sentry in another. Before shipping the `anthropic` Python SDK upgrade from 0.x, what do I look for?*

Look for three strings: `HTTPXClientInstrumentor`, `opentelemetry.instrumentation.httpx` and Sentry's `HttpxIntegration`.

```bash
rg -n -F 'HTTPXClientInstrumentor' .
rg -n -F 'opentelemetry.instrumentation.httpx' .
rg -n -F 'HttpxIntegration' .
```

Each one marks tracing or APM (application performance monitoring) instrumentation that works by patching `httpx`. Version 1.x of the SDK moved its HTTP layer to `httpx2`, the maintained fork, so instrumentation that patches `httpx` stops seeing Anthropic SDK traffic. No error is raised when that happens, which means a clean deploy doesn't prove that your SDK requests are still being traced. Exclude virtualenvs and vendored code from the search.